**Generic type erasure and Java schema derivation**

Generic type erasure limits where the Claude Java SDK can derive a JSON schema for structured outputs. Java keeps generic type information for fields in a class's metadata, while erasure applies in other scopes. A field such as `BookList.books`, typed `List<Book>`, can therefore yield a schema. A local variable that is also typed `List<Book>` cannot yield a valid one.